Teams that use Blackthorn Events to turn Salesforce into an event platform can have Claude operate it directly instead of exporting data or copying and pasting it. Claude works on the live Salesforce org, where it can create, query and report on events, attendees, tickets, sessions, forms and email campaigns. The connection that makes this possible is Blackthorn's MCP server, which appears in the Claude marketplace as Blackthorn Forge MCP for Native Salesforce Event Management.